# Worked Example: Tracing the build Command

The advanced example in the plugin-structure skill, which belongs to the plugin-dev plugin in Anthropic's anthropics/claude-plugins-official repository, describes a made-up Claude Code plugin called enterprise-devops. Following its `build` command shows how three files relate.

**The manifest.** Commands in this plugin are Markdown files sorted into category folders. The `plugin.json` manifest names those folders with `"commands": ["./commands/ci", "./commands/monitoring", "./commands/admin"]`. The build command is in the first of them, at `commands/ci/build.md`.

**The command file.** It opens with YAML frontmatter, a metadata block between `---` lines:

```markdown
---
name: build
description: Trigger and monitor CI build pipeline
---
```

A Markdown body follows, with a process in four steps. Validation checks prerequisites such as branch status and uncommitted changes. Trigger starts the build through the github-actions MCP server. Monitor tracks progress with real-time logs and alerts on failures. Report summarizes results, including build status and test coverage.

**The server definition.** The server used in the Trigger step is defined in `.mcp.json`, inside the top-level `mcpServers` object:

```json
"github-actions": {
  "command": "node",
  "args": ["${CLAUDE_PLUGIN_ROOT}/servers/github-actions-mcp/server.js"],
  "env": {
    "GITHUB_TOKEN": "${GITHUB_TOKEN}",
    "GITHUB_ORG": "${GITHUB_ORG}"
  }
}
```

Its two neighbors in that object have the same three fields, `command`, `args` and `env`. The `kubernetes` server also runs with `node`, and `terraform` runs with `python`. The token reaches the server as an environment variable reference in `env`. Neither GitHub variable has a fallback, unlike the `kubernetes` entry, where `"K8S_NAMESPACE": "${K8S_NAMESPACE:-default}"` applies the `${VAR:-default}` form.